To run the evaluation that accompanies Anthropic's cookbook guide on Retrieval Augmented Generation (RAG), a reader should look for the instructions in `evaluation/README.md`. That path is relative to the guide's own folder, `capabilities/retrieval_augmented_generation/`, in the anthropics/claude-cookbooks repository on GitHub. The guide is called "Retrieval Augmented Generation with Claude", and the scripts in its `evaluation/` directory use Promptfoo.